**Q: We run Claude Desktop on 3P. Do I have to install a separate GitHub MCP server on every laptop before people can use GitHub from Claude?**

No. Claude Desktop on 3P (the third-party deployment of the desktop app) includes a bundled GitHub connector, and an administrator turns it on through the `managedMcpServers` managed-configuration key. Add an entry whose `server` field is `github`:

```json
{
  "name": "github",
  "server": "github"
}
```

The `server` field names which bundled connector the entry activates, and you set it instead of a transport. If you build the configuration in the in-app configuration window, this entry type appears under the name **GitHub**. It has its own fields, including `clientId`, `host`, `scope`, `toolsets` and `readOnly`. Older app versions drop an entry that lacks `clientId`, like the one above, so update them first.